# Troubleshooting: a Go MCP server breaks after you add a print statement

**Symptom.** A Model Context Protocol (MCP) server written in Go uses the STDIO transport, meaning that it exchanges JSON-RPC messages with its client over standard input and output. It worked until someone added a line of debug output, and now it is broken.

**Cause.** Search the code for `fmt.Println()` and `fmt.Printf()`. Both write to standard output (stdout), and text written to stdout corrupts the JSON-RPC messages. A STDIO-based Go server must never call either function.

**Fix.** Send the message to standard error (stderr). The shortest repair is to swap the package name, because `log.Println()` defaults to stderr:

```go
// Breaks a STDIO server
fmt.Println("Processing request")

// Safe: defaults to stderr
log.Println("Processing request")
```

If you would rather name the destination in the call itself, pass `os.Stderr` to one of the `Fprint` functions. Use `fmt.Fprintf(os.Stderr, ...)` for a formatted message, or `fmt.Fprintln` for a plain line:

```go
fmt.Fprintln(os.Stderr, "Processing request")
```

A logging library is also acceptable, provided that it writes to stderr or to files. Each of these options leaves stdout to the protocol.

**When this entry does not apply.** The ban on stdout concerns STDIO-based servers. An HTTP-based MCP server in Go may log to standard output, since that output doesn't interfere with HTTP responses. Check which transport the server uses before you blame a `fmt.Println()` call.